**Q: What do I have to set up once before my Zoom Team Chat bot can receive webhooks?**

A: Two steps, according to the Team Chat webhook guide in the Zoom plugin (a partner-built Claude plugin in anthropics/knowledge-work-plugins). First, configure the Bot Endpoint URL, the address where Zoom will POST events, in Zoom Marketplace. The guide shows an ngrok HTTPS address for development and your own domain for production:

- Development: `https://abc123.ngrok.io/webhook`
- Production: `https://yourdomain.com/webhook`

Second, verify the endpoint. Zoom sends a validation request when you save the URL, so your server has to answer that request. Both steps are one-time setup; after them, each event at runtime goes from a user action to a Zoom webhook, then to your handler and its response.